**Q: Does Anthropic's invention-intake skill only apply patent doctrine, or does it consider whether my company would even want the patent?**

It does both. The `/ip-legal:invention-intake` skill, part of the ip-legal plugin in Anthropic's claude-for-legal repository, runs six screens on an invention disclosure. Screen 6, strategic value, asks whether the invention aligns with the company's patent strategy as recorded in the practice profile, the file that the plugin's cold-start interview writes about your practice. The skill describes this as the point "where the screen becomes company-specific rather than doctrinal." In the resulting memo, the strategic value row carries one-line reasoning that is referenced to that profile.